A technology reporter on deadline wants to know whether Anthropic's protections for its browsing assistant made a measurable difference, and what the result can be compared with.

Anthropic reported the figures on August 25, 2025, for the pilot version of Claude in Chrome. The measure was the success rate of prompt injection attacks, in which hidden instructions trick an AI into harmful actions, so lower is better. Adding safety mitigations to the extension's autonomous mode reduced that rate from 23.6% to 11.2%. The comparison point was Anthropic's existing Computer Use capability, where Claude could see the user's screen but without the browser interface. Anthropic said the improvements brought browser attack success rates below computer use levels and called this a meaningful improvement. The reporter should attribute the numbers to Anthropic's own testing, and note its statement that work remained in uncovering novel attack vectors.